Adding a permission and substituting it lead to different `ant` CLI profiles for Claude API organization administration. Substitution leaves a token with only `org:admin`, and such a token is unable to call Claude; that is the effect of `--scope "org:admin"`. Addition keeps the scopes a login already requests, so other commands still run, except where the profile already stores `org:admin` alone. From `ant` 1.39.0 on, addition has its own flag, `--admin`:

```sh
ant auth login --profile admin --admin --base-url https://api.anthropic.com
```

The last flag keeps the login off any proxy or gateway named in `ANTHROPIC_BASE_URL`.